Prompt caching comes first in the order of Claude API cost levers, the individual changes that reduce spend per completed task. It is worked before input hygiene, loop hygiene, output hygiene and batch processing, and well before tradeoffs such as effort or model choice. It also stays on permanently. Caching is a free win, meaning it lowers the bill without lowering output quality, so it is kept as a standing part of the setup and not treated as a temporary measure.